**Q: I'm pretty casual with Claude. Mostly I paste in an email or a chunk of a document and ask it to help. Would the Anthropic and Andela "Connectors" webinar even be relevant to someone like me?**

Yes, you are the audience Anthropic named. The invitation to "Connectors: put Claude to work in the tools you use every day," scheduled for December 18, 2026, says: "If you copy and paste into Claude to give it context, this session is for you." Connectors link Claude to tools such as your email, calendar, files and chat. The session was set to show two things about them: how they bring that context into Claude, and how they let Claude take action.